A batch request that Claude refuses never yields a credit token, and neither does a request using `resumption`, which should resume on another model instead. The same goes for a refusal after a tool call that didn't match your schema, a model without fallback credit support, an unmet extra condition for the refusal category, or a request with neither cache reads nor continuable output. In each case, under the Claude API's fallback credit beta, `fallback_has_prefill_claim` and `stop_details.fallback_credit_token` come back as `null`.